**Null email on a session: does that prove the account was deleted?**

*I planned to flag those rows as "deleted user."*

That label would sometimes be wrong. On a local session (one run on a user's machine) in the Claude Enterprise Compliance API, `user.email_address` is `null` in two cases: the account has been deleted, or the user is no longer a member of an organization your key can read.

```json
{
  "workspace_id": null,
  "user": {
    "id": "user_01HqRsTuVwXyZaBcDeFgHiJk",
    "email_address": null
  }
}
```

In this excerpt, `user.id` still identifies the person, because it is always set and survives account deletion. The `null` in `workspace_id` is unrelated to the account and means that the session was not associated with a workspace.